**Turning model output into a quality score**

Anyone evaluating a prompt needs an objective signal of how good its outputs are. The usual form of that signal is a number on a 1–10 scale, with 1 at the poor end and 10 at the high-quality end, though other measurable feedback is possible. The component that takes model output in and hands this feedback back is called a grader, the term used in the Claude with Amazon Bedrock course on Claude Academy.